**Q: Quick rundown, please: what's different about browser and computer tools between Claude Haiku 4.5 and Claude Haiku 5.5?**

One tool is added and one stops working. The browser use tool is new on Claude Haiku 5.5, and its arrival requires no action in existing code.

The breaking change is `computer_20250124`, which returns an error on Claude Haiku 5.5. Replace it with `computer_toolset_20260801`. Amazon Bedrock users have a second option, because `computer_20251124` also works there. An agent ported from Claude Haiku 4.5 therefore needs its tool definitions checked for the `computer_20250124` string, and every occurrence has to be swapped before the model change ships.